A software director is stuck with an aging test system that everyone agrees needs replacing, but nobody can spare the weeks it would take. Anthropic's December 9, 2025 article on enterprise AI agents reports a comparable situation at Doctolib, a healthcare company. According to Anthropic, Doctolib rolled out Claude Code, Anthropic's tool for helping teams move from prototype to production faster, across its entire engineering team. The company replaced legacy testing infrastructure in hours instead of weeks and shipped features 40% faster. Two details matter for the director's comparison: the rollout covered the whole engineering team, and the reported gains covered both the test replacement and feature delivery.